**I want to mark up a paper hosted on Zenodo in the PDF Viewer plugin. Which link should I hand over, and does the site have to be on some approved list?**

Hand over the link that points directly at the PDF, not the landing page that describes the paper. The `view-pdf` skill of the PDF Viewer plugin, from the GitHub repository anthropics/knowledge-work-plugins, supports any direct HTTPS PDF URL. It names bioRxiv, Zenodo and OSF as examples and follows them with "etc.", so they illustrate the rule and are not a closed list. The two requirements are that the URL uses HTTPS and that it is the direct PDF link. arXiv is treated separately: its `/abs/` URLs are converted to the PDF automatically.